A machine without Rust needs the toolchain installed before an MCP (Model Context Protocol) server can be written on it in that language. The method depends on the operating system. Windows users fetch and run `rustup-init.exe`, available at https://rustup.rs/. Users of macOS or Linux pipe the install script into a shell with `curl --proto '=https' --tlsv1.2 -sSf https://sh.rustup.rs | sh`. On any platform, `rustc --version` and `cargo --version` confirm that the install worked.